**If I write `api.example.com:8443` in the sandbox egress allowlist, is normal HTTPS on 443 still covered? Self-hosted Claude Managed Agents.**

No. In `egress.allowed_hostnames` (environment variable `CMA_EGRESS__ALLOWED_HOSTNAMES`), an entry that names a port allows that port alone, so `api.example.com:8443` opens only 8443. The portless form works differently: `api.example.com` allows port 443 for `https` URLs and port 80 for `http` URLs, and it doesn't cover 8443.

The setting lists the exact public hostnames that sandboxes can reach through the egress gateway, and it has no default. Set it only together with `egress.gateway_enabled: true`, because otherwise the server doesn't start.